After submitting its application, a company that wants to offer Enterprise Frontier Safeguards (EFS) to end customers on Amazon Bedrock waits for Anthropic's review. To learn whether approval has come, it checks for the status `eligible`. Once that value is returned, the application is approved. The check runs in the AWS CLI against `us-east-1`, using `get-trusted-access-program`:

```bash
aws bedrock get-trusted-access-program \
  --program-identifier anthropic-efs-platform \
  --region us-east-1
```